Every time Yuki needs to sign in to her Sentry server, she starts a full Claude Code session, opens the interactive `/mcp` panel, authenticates, and quits again. She would like a single shell command for it.

Claude Code provides one. `claude mcp login <name>` runs the OAuth flow for a Model Context Protocol (MCP) server that is already configured, with no need to open the `/mcp` panel. It covers HTTP servers, SSE servers, and claude.ai connector servers.

```bash
claude mcp login sentry
```

The reverse operation is also available from the command line. When Yuki wants to drop her saved sign-in, perhaps before authenticating under a different Sentry account, `claude mcp logout <name>` clears the OAuth credentials stored for that MCP server:

```bash
claude mcp logout sentry
```